**Smarter Drafter: template-based legal drafting inside Claude**

Smarter Drafter is a plugin listed in the Claude marketplace on claude.com. It lets users draft client-ready legal documents from their own firm's approved templates while working inside Claude.

The link between the two systems is called the Smarter Drafter MCP. It connects Claude to the firm's document automation engine, the system that assembles finished documents. Once connected, a user drafts through natural conversation: the user describes the needed document in a prompt, and the work proceeds from that description. The plugin's listing describes the documents produced this way as ready for clients and for the courtroom.

The arrangement separates the conversation from the generation of the document. Claude's part is to gather the information and to select the template. Smarter Drafter's part is to generate the document, and according to the listing it always does so deterministically. The listing describes the result as "identical to completing the form manually," which means that the conversational route and the manual route lead to the same document.

That separation sits behind the listing's claim about the wording of the output. The Smarter Drafter listing states that "Every word in the output comes from your firm's approved precedents," and it sums up the consequence as "No hallucinated clauses, no fabricated citations." These statements are the listing's own claims about the plugin, and they concern the document that Smarter Drafter generates after Claude has collected the information and chosen the template.